**Q: Our deploy-preview job skips Dependabot by checking the actor. That still holds once PR Steward works on those pull requests, doesn't it?**

Don't count on it. PR Steward's pushes, and the labels that it adds and removes, can trigger your GitHub Actions workflows, and those workflows can then run the updated dependency from the bot's pull request. Suppose a job is skipped with a condition like this one:

```text
github.actor != 'dependabot[bot]'
```

That job can run when PR Steward is what triggers the workflow. The same goes for a `github.actor` condition that names any other bot you list for PR Steward in `.claude/skills/steward/SKILL.md`. Check what each such job can reach.